Claude can call a Google tool that reads a credential or runs a command even when credential minting is blocked on its Google Cloud connection in Claude Tag's federated agent access. This can happen at the Model Context Protocol (MCP) endpoints that some Google APIs offer, for example `https://bigquery.googleapis.com/mcp`. At those endpoints, any tool that IAM allows is callable, except where the whole service is refused. The setting that leaves MCP tool calls unchecked is **Block requests that mint new credentials**, which is best effort and doesn't replace least-privilege IAM.